**Q: Two arguments in our Python client code worry me ahead of the Anthropic SDK 1.x move: `compaction_control`, and raw bytes sent as `body=`. Do they carry over?**

Neither does. Both are breaking changes in `anthropic` 1.x, and each has a replacement.

`compaction_control` is replaced by server-side compaction, so code that set it moves to that feature.

For the bytes, the fix is a different keyword. A payload that went in as `body=` now goes through `content=`:

```python
# 0.x, where payload is bytes
body=payload

# 1.x
content=payload
```

That edit concerns `bytes` payloads specifically, so check the type of the value before changing a `body=` argument.